**The `compaction` param and tool runners (Anthropic TypeScript SDK)**

The `compaction` param, part of the `compact-2026-09-04` beta, asks the API to return a summary block that replaces the messages it summarizes. It works on `messages.create()`, but it can't be set on a runner from `anthropic.beta.messages.toolRunner()`. The reason is that a runner sends many requests in a loop, and each of them would compact again. Inside a tool runner, use the method below instead, with `betas: ['compact-2026-09-04']` passed at creation.

```ts
runner.compactBeforeNextTurn();
```